# Reference card: whom to contact about data handling for Claude in Microsoft Foundry

Two contacts handle data questions for Claude in Microsoft Foundry: your Anthropic account team and your Microsoft seller. Some requests can go to either one, while others are directed to Anthropic's team.

| Request | Contact |
|---|---|
| Ask about an Azure subscription's retention settings | Anthropic account team or Microsoft seller |
| Request legacy zero data retention (Legacy ZDR) | Anthropic account team or Microsoft seller |
| Ask whether you qualify to use Covered Models with zero data retention | Anthropic account team |
| Request the HIPAA configuration | Anthropic account team |

**Retention settings.** What Anthropic keeps from Foundry calls is configured by Anthropic, one Azure subscription at a time, so a retention question is always a question about a particular subscription.

**Legacy ZDR.** The arrangement is offered under both hosting options, Hosted on Azure and Hosted on Anthropic. It is limited to eligible customers, it has to be requested, and it depends on Anthropic's approval.

**Covered Models.** These are models that require 30-day data retention unless you qualify to use them with zero data retention. Put the qualification question to the Anthropic account team even when your subscription already has Legacy ZDR. If you plan to use them on Foundry with 30-day retention, the procedure is in the support article "Data retention practices for Covered Models" on support.claude.com. The Claude Console steps are not the ones to follow.

**HIPAA configuration.** This configuration is enabled on the Azure subscription and is one of the conditions for HIPAA readiness. The HIPAA Implementation Guide at trust.anthropic.com/resources gives the requirements and the covered features.